**Two ways Auto mode gets turned off in Code sessions**

If **Auto mode** is off in a Code session of Claude Desktop on 3P (third-party), there are two places worth checking. One is a separately deployed Claude Code managed-settings file, which is able to disable the mode. The other is the app's own configuration, where the key that governs Auto mode is `autoModeEnabled`. Claude Desktop hands that key to the Claude Code process for every Code session.